Setting an input-token trigger for tool-result clearing takes two nested structs in Go. The inner one holds the number, here 30000, and the outer one is a union that points to it:

```go
trigger := anthropic.BetaClearToolUses20250919EditTriggerUnionParam{
    OfInputTokens: &anthropic.BetaInputTokensTriggerParam{Value: 30000},
}
```

The wrapper is required because the Anthropic Go SDK defines this setting as a union. The result is assigned to the `Trigger` field of `BetaClearToolUses20250919EditParam`, the Claude API context-editing edit (beta `context-management-2025-06-27`) that clears old tool results.